**Matching a command, path, or URL in a Claude Code rule**

To match on a shell command, a file, or a host, use forms like `Bash(rm *)`, `Read(./path)`, and `WebFetch(domain:host)`. Writing `Bash(command:rm *)` gets the rule ignored with a startup warning, as a compound command would be able to get around it. WebFetch's `url`, NotebookEdit's `notebook_path`, `path` on Glob and Grep, `file_path` on Write, Edit, and Read, and `command` on PowerShell and Bash are all primary content fields, which Claude Code's `Tool(param:value)` parameter matching can't target.